Viktor supports a design-tools team on Windows. He has already told Claude Code under WSL to follow Windows policy through the machine-wide HKLM registry key. Some rules also live in the per-user HKCU registry, and those aren't reaching the Linux sessions.

The cause lies in how `wslInheritsWindowsSettings` treats HKCU. This Claude Code managed setting makes WSL read managed settings from the Windows policy chain, and it must first be turned on by an admin source: HKLM, or a managed settings file or drop-in under `C:\Program Files\ClaudeCode\`. After that, HKCU policy joins the chain on WSL only if HKCU also sets the key to `true`.

Viktor therefore adds `wslInheritsWindowsSettings` with the value `true` to the HKCU policy as well. HKCU still ranks lowest, beneath HKLM, the Windows managed settings file and `/etc/claude-code`.